**Q: Admin here. We already allow every tool on a couple of our Claude connectors. Am I right that the new open-the-app features will just appear, and that my controls work as before?**

Yes on both points. Anthropic's November 10, 2026 update lets a supported connector's tool open beside a Claude conversation. If your organization already allows all of a connector's tools, that connector's new features appear as they roll out. Admins can restrict a connector's tools the same way they did before the update. The features are part of the new Claude experience, so users see them once their account is updated with the new Claude or the organization turns it on.